Two friends both run the Claude desktop app inside disposable VMs and want Claude Code to work in the Code tab with almost no approval prompts. Lucas has a personal Max plan. Hana uses her employer's Team plan, and she copied his steps without success.

What they want is Bypass permissions, the permission mode that runs everything without asking apart from a few exceptions. It is intended for isolated containers and VMs only. Who controls it depends on the plan. On Pro, Max, and Ultra plans, it requires the **Allow bypass permissions mode** toggle in Desktop settings, so Lucas turns that on and then picks the mode in the mode selector under the prompt box. On Team and Enterprise plans, organization policy controls the mode in place of that toggle, so Hana's access depends on what her organization has set.